A team that wants both the agent service and the tool sandboxes of Claude Managed Agents inside its own cloud account or on-premise data center is looking for self-hosted Claude Managed Agents. Under this option, the team operates those two parts, while inference happens either at Anthropic or at another provider the team selects. The route to access is the organization's Anthropic account team, which takes the request.